The Voyage 4 general-purpose models from Voyage AI split along one trade-off. `voyage-4-large` is recommended for the best quality, `voyage-4-lite` for the lowest latency and cost, and `voyage-4` for balanced performance. Each converts text into an embedding, a vector used to measure semantic similarity. In the `voyageai` Python package, the choice goes in the `model` argument:

```python
import voyageai

vo = voyageai.Client()
result = vo.embed(["Sample text 1"], model="voyage-4-large", input_type="document")
```

These are Voyage AI models, not Anthropic models, because Anthropic does not offer its own embedding model.